Oleksandr runs a chess club website with a chat assistant powered by Claude on Google Cloud's Vertex AI. After his clock function returns "12:47:13", he glues it into a fixed sentence template and shows that to members, because he is unsure what Claude would do if he sent the value back.

The last step of Claude's tool use workflow produces that reply for him. His final request needs three things: the complete message history, the tool result block that carries the function's output, and the tool schema that describes the function. Claude then responds with a regular text message that incorporates the information from the tool execution. A member who asked what time it is gets an ordinary written answer built on the "12:47:13" that the function supplied, and Oleksandr can display that text in place of his template.